**Q: Which endpoint do I call to kick off a workflow run in Claude Managed Agents? I assumed I'd also get a permission prompt first.**

There is no such call. A workflow run is the background execution of a program that the agent writes to coordinate many agents. With dynamic workflows enabled (Managed Agents beta; unavailable on Amazon Bedrock), you describe the work in a `user.message`, and the agent determines whether and when to start a run.

You steer that decision with instructions in the message or the system prompt, for example:

```text
When you're asked to review more than a few contracts, start a workflow run that reads them in parallel and combines the findings.
```

Don't expect a prompt either. Permission policies apply to the tools that a run's agents call, not to starting the run.